**`time_limit`, `failed`, and `not_supported` in Inference hooks**

`time_limit`, `failed`, and `not_supported` explain a `sensitivity_labels.type` of `not_checked`, which means Anthropic either didn't read an upload's Microsoft Purview labels or didn't finish reading them. `time_limit` marks a read that outlasted the 1 second Anthropic waits. `failed` covers a read that failed, was skipped, or gave an answer Anthropic couldn't rely on. `not_supported` means the upload route doesn't read labels. A `null` reason means no other one fits. These values arrive in file frames, the per-upload requests of Inference hooks (Claude Enterprise only, with file checks in beta).

```json
{ "type": "not_checked", "reason": "time_limit" }
```